# Who can export Claude data: a reference by plan and role

The place to start a Claude data export depends on your plan and on your role in an organization.

| Who you are | Precondition | Where to export | Whose data |
|---|---|---|---|
| Individual on Free, Pro, Max, or Ultra | None | Settings > Privacy, "Export data" | Your own |
| Member on Team or Enterprise | "Allow members to export their own data" is on | Settings > Privacy, "Export data" | Your own |
| Primary Owner on Team or Enterprise | None | Organization settings > Data and privacy | The whole organization's |

**Individuals.** Exports of user information and chat history are available on all four individual plans. Use Claude Desktop or the web app, since the export can't be started from Claude for iOS or Android.

**Team and Enterprise members.** Self-service export depends on an organization-level switch named "Allow members to export their own data". An Owner or Primary Owner has to turn it on. After that, members export their own chats with the same "Export data" button that individuals use. A member who can't find the button should ask an owner whether the setting is on.

**Primary Owners.** The "Export data" button does not appear in a Primary Owner's personal settings, so its absence there is expected. Primary Owners go to Organization settings > Data and privacy, where the export covers the entire organization rather than one person's account.